**Q: So I was reading the support-ticket routing demo in the Claude Cookbook and got curious. One team is just called "product". What kind of answer is that prompt meant to give?**

That route is for teaching people about features. In the Python routing example of the "Basic workflows" recipe (December 19, 2024), the `"product"` prompt casts the model as a product specialist whose reply opens with "Product Support Response:". Its guidelines say to focus on feature education and best practices, include specific examples of usage, link to relevant documentation sections, and suggest related features that might help. The closing style instruction is "Be educational and encouraging in tone." It sits beside the billing, technical and account routes in a sample implementation that is not production code.